Six webhook event names are enough to cover every Zoom RTMS product, according to the SDK Quickstart in the Zoom plugin's RTMS skill. A stream's start is signalled by `meeting.rtms_started`, `webinar.rtms_started` or `session.rtms_started`. Its end is signalled by `meeting.rtms_stopped`, `webinar.rtms_stopped` or `session.rtms_stopped`. The quickstart's `@zoom/rtms` code collects the start names in an array called `RTMS_EVENTS` and the stop names in one called `RTMS_STOP_EVENTS`.